**Starting over with a blank slate on writing style**

A grant writer let Claude study his sent mail during a month when he was mostly sending terse scheduling notes. The drafts now come out clipped, and he would rather wipe everything than patch it.

In the Claude for Outlook add-in (Pro, Max, Team, and Enterprise plans), he opens Settings, goes to Writing style, and selects "Delete what Claude has learned about my writing". That removes three things: the style guide that Claude wrote from his sent mail, Claude's scratchpad, and what Claude learned from his edits on this device.

If he later wants a fresh guide, he selects "Learn my writing style" in the same place and confirms, and Claude reads his recent sent mail once to write it. Without a guide, drafts usually end with a short closing and his first name.